**Do I have to build a result object for clicks and typing in my computer toolset driver, or send back a fresh screenshot?**

Neither. In the beta computer toolset of Anthropic's Python and TypeScript SDKs, only `screenshot`, `zoom`, and `cursor_position` have result types. All remaining tools in your driver (the class that works the mouse and keyboard) return either nothing or one line of text. Claude gets a brief confirmation, such as `Clicked.`, and if you returned a line, it follows in its own text block. This TypeScript method returns nothing, with `display` as your own desktop wrapper:

```typescript
protected override async left_click(
  ctx: BetaToolsetCallContext,
  input: BetaComputerLeftClickInput
): Promise<void> {
  await this.display.click(input.coordinate, input.text);
}
```